An investor relations officer is preparing a slide with a market share figure on it. She expects someone in the room to ask where the number came from and whether it agrees with the research firm's published figure. If she gets it through IDC Quanta in Claude, both questions have an answer. According to Anthropic's October 28, 2026 article on IDC, Quanta, IDC's technology intelligence platform, gives Claude the same data and definitions an IDC analyst works from. The article says this is why a market share or growth rate matches what IDC would publish. Each answer also cites the IDC document or dataset it came from, so she can name that document or dataset when a colleague asks about the figure.